`mouse_move` moves the cursor to a specified (x, y) pixel coordinate. It is an action of the computer toolset in the Claude Messages API, and its input type is `ComputerMouseMoveInput`. The action's description limits its use: "Use this ONLY to hover without clicking; otherwise use a click action directly." The target point goes in `coordinate`:

```json
{
  "coordinate": [512, 384]
}
```